Priya's Rust tool returns a list of weather alerts. She was about to invent a wrapper struct with a single `alerts` field, only so that the tool's JSON result would be an object instead of a bare list.

Under Model Context Protocol (MCP) revision 2026-07-28 she does not need the wrapper. That revision is the first one to allow a tool's `structuredContent`, the machine-readable part of its result, to be a JSON array at the top level. The Rust weather server tutorial, which uses the `rmcp` crate, does this for `get_alerts` by declaring `Vec<Alert>` as the output schema:

```rust
#[tool(
    description = "Get weather alerts for a US state.",
    output_schema = schema_for_output::<Vec<Alert>>()
)]
```

The result is an array of `Alert` items with no object around it. Priya should keep the revision in mind, because earlier MCP revisions did not permit a top-level array there.